**My Claude widget says "Update in Claude." Did I break something?**

*I asked Claude to build a calendar widget for my iPhone, then didn't open the app for over a week. Now the widget has stopped changing.*

Nothing is broken. Custom widgets that Claude for iOS makes in a chat (in beta on Pro, Max, and Ultra) need you to open the Claude app at least once a week if they use a connected app, Claude, or your location, or get content from a scheduled task or a chat. After about seven days without the app, such a widget can stop getting new content and say "Update in Claude." It also stops reading your location after seven days. A scheduled task behind the widget may keep running until you delete it.